**Code review: a settings change for workload authorization grants**

A pull request enables workload authorization grants (WAG), the beta feature through which a self-hosted Claude Managed Agents server trades a signed grant for an agent's OAuth access token. The authorization server here is Keycloak, and `login.example.com` is a new private host whose DNS records the team controls.

```yaml
mcp:
  allowed_hostnames:
    - mcp.example.com
    - login.example.com:443
agent_identity:
  wag:
    authorization_servers:
      - issuer: https://login.example.com
        urls:
          - https://mcp.example.com/tickets
          - https://mcp.example.com/billing
```

**Missing port.** `mcp.example.com` without a port allows all ports on that host. Name the one in use: `mcp.example.com:443`.

**Private host.** Since the team controls its DNS records, `login.example.com` also goes under `mcp.private_hostnames`. That entry takes the name alone, with no port.

**Two URLs under Keycloak.** For Keycloak, `urls` holds only one MCP server's full URL, so remove the second. The `issuer` is in the right place under `agent_identity.wag.authorization_servers`. Please check whether this server requires a client, and add `client_id` if so.

**`urls` is not a fence.** The author's description says that `urls` confines traffic to the listed paths. It doesn't. Anyone able to save an agent or start a session can make the server send MCP requests to any path on an allowed host and port.

**Check the rest of the file.** The token endpoint must not appear in `agent_identity.direct.audiences`. An MCP server could otherwise offer an agent token at that endpoint as a grant.